**Q: What do I need installed to try the Kubernetes tier of the Claude Agent SDK hosting cookbook on my own machine?**

The Kubernetes tier (Tier 3) in anthropics/claude-cookbooks lists four tools and one environment variable:

- **kind** provides a local Kubernetes cluster that runs in Docker.
- **kubectl** applies the manifests and lets you inspect the cluster.
- **docker** builds the container images.
- **`openssl`** generates the TLS certificate for the egress proxy, the component that relays agent traffic to Anthropic's API.
- **`ANTHROPIC_API_KEY`** must be set as an environment variable.

With these in place, the local quickstart script `kind-quickstart.sh` can bring up the deployment.